**My agent has to search a codebase, patch a few lines, then run a script. I assumed I'd need to implement grep and an editor as custom functions. Is that right for Claude Managed Agents?**

No, both jobs are handled by built-in tools. The file operations tools in Claude Managed Agents (currently in beta) offer five actions on files in the sandbox: read, write, edit, glob, and grep. Claude can locate code with glob and grep, then change it with edit. For the script, the built-in Bash tool runs shell commands.

Both tools act inside the sandbox that the session's environment defines. That is either an Anthropic-managed cloud sandbox or a self-hosted sandbox on your own infrastructure.